# Worked example: building the tool names of the Miggo MCP server

The Miggo MCP server, listed in the Claude marketplace, gives Claude tools for querying a user's Miggo security environment through Miggo's public API. Every tool name shown on its listing can be built from two parts, a resource type and a suffix.

**Step 1: pick a resource type.** There are six: `services`, `endpoints`, `third_parties`, `findings`, `vulnerabilities` and `dependencies`. Five of them match the words in the listing's description directly. The sixth, `third_parties`, corresponds to what the description calls third-party integrations.

**Step 2: pick a suffix.** There are four: `_search`, `_get`, `_count` and `_facets`.

**Step 3: join them.** The resource `findings` with the suffix `_get` gives `findings_get`. The resource `vulnerabilities` with `_count` gives `vulnerabilities_count`. Repeating this for every pair yields the full list:

```
services_search         services_get         services_count         services_facets
endpoints_search        endpoints_get        endpoints_count        endpoints_facets
third_parties_search    third_parties_get    third_parties_count    third_parties_facets
findings_search         findings_get         findings_count         findings_facets
vulnerabilities_search  vulnerabilities_get  vulnerabilities_count  vulnerabilities_facets
dependencies_search     dependencies_get     dependencies_count     dependencies_facets
```

**Step 4: compare with the stated total.** Six resource types with four suffixes each make 24 names, and these 24 are the tools that the listing shows by name. The description on the same listing says that the extension provides 25 tools to explore and analyze application security posture. The stated figure is therefore 25, while the naming pattern accounts for 24.